The `access_policies` value for the Claude for Office add-in is one JSON array of statements, and statements can be combined in it as needed. A statement's `action` accepts either a single feature slug or an array, which applies the statement to several actions:

```json
[
  { "effect": "deny", "action": "addin.access", "resource": { ... } },
  { "effect": "deny", "action": ["file.upload", "skills.authoring"] }
]
```

Once finished, the JSON is handed to the manifest command of the claude-for-msft-365-install plugin as one more key.